**`onMyMediaChange` (Zoom Apps SDK)**

`onMyMediaChange` is the Zoom Apps SDK event that fires when the user's video changes, namely on a camera switch, on the "Original ratio" toggle or on the "HD" toggle. As described in the Zoom plugin's Layers API reference, the event carries the device-pixel dimensions of the source video in `event.media.video.width` and `event.media.video.height`. An app can use those values to redraw its Layers layout if needed.

```javascript
zoomSdk.addEventListener('onMyMediaChange', (event) => {
  // event.media.video.width / height — device pixels of source video
  // Redraw your layout if needed
});
```